**The default compaction prompt**

The default compaction prompt on the Claude API is what the model receives when no custom `instructions` are set on the `compact_20260112` edit. It asks for a continuity summary wrapped in a summary block:

```text
You have written a partial transcript for the initial task above. Please write a summary of the transcript. The purpose of this summary is to provide continuity so you can continue to make progress towards solving the task in a future context, where the raw history above may not be accessible and will be replaced with this summary. Write down anything that would be helpful, including the state, next steps, learnings etc. You must wrap your summary in a <summary></summary> block.
```